**Runbook: Four Conditions That Should Halt an EFS Application**

Before continuing with an application for Enterprise Frontier Safeguards (EFS, in beta) in the Verification Portal, Anthropic's site for applying to programs, check for these conditions. They matter when a software vendor that offers Claude in its product has sent your company an application link.

**Condition 1: Your organizations take part in other Anthropic access programs.**
Some of those programs can't be combined with EFS. Give your Anthropic account team or Anthropic support a list of the programs in use. The Cyber Verification Program is compatible with EFS.

**Condition 2: The organization has HIPAA readiness on, or processes protected health information (PHI).**
HIPAA readiness blocks EFS for that organization. On Claude Platform, accepting the terms yields EFS access only where the organization doesn't process PHI. Holding a Business Associate Agreement (BAA) with Anthropic makes no difference to this limit. A BAA also means that EFS isn't currently available on Claude Models on Google Cloud (Google managed) or on Amazon Bedrock.

**Condition 3: The company holds a BAA with Anthropic together with Legacy zero data retention (Legacy ZDR).**
Put EFS in a new organization. Give no confirmation that the present organization is PHI-free. That warning applies to both channels, the portal and the account team.

**Condition 4: You represent a government agency and the portal asks for a business check.**
Leave the check unstarted until you have asked your account team or contacted Anthropic support.

Anthropic support is reachable at https://support.claude.com/en/articles/9015913-how-to-get-support.